**Running sandboxed code in batched Claude requests**

A developer who wants batched Claude requests to analyze data or generate files in Anthropic's sandbox can add the code execution tool to them. No separate batch rate needs to go into a cost estimate for those tool calls, because they cost what they would in ordinary Messages API requests. The interface that supports this is the Messages Batches API.